**`to_*` and `from_*` fields on cross-thread messages**

The `to_` and `from_` prefixes identify the other party in the two cross-thread message events of Claude Managed Agents (beta). A thread is one agent's event stream within a multiagent session.

| Event | Other party | Message |
|---|---|---|
| `agent.thread_message_sent` | `to_session_thread_id`, `to_agent_name` (destination) | `content` |
| `agent.thread_message_received` | `from_session_thread_id`, `from_agent_name` (origin) | `content` |

Both events hold the message in `content`. The sent event says where the message went, and the received event says where it came from.